# Finding where a configuration change came from (TypeScript Agent SDK)

To distinguish one kind of configuration change from another, a hook in the TypeScript Agent SDK checks `source`. Four values name settings (`"user_settings"`, `"project_settings"`, `"local_settings"`, `"policy_settings"`) and the fifth is `"skills"`. A path is not guaranteed, because `file_path` is declared optional and needs a fallback. Inputs of this shape have `hook_event_name: "ConfigChange"` and the type name `ConfigChangeHookInput`.

```typescript
function describeChange(input: ConfigChangeHookInput): string {
  return `${input.source}: ${input.file_path ?? "no path"}`;
}
```